**When a Team or Enterprise desktop app is too old for screen control**

A Team or Enterprise member may update Claude Desktop and still be on a build too old for computer use, the public beta feature that lets Claude control the screen once an Owner has enabled it. What to do depends on how updates arrive. Normally, the user should try checking for updates again at a later time. If auto-updates are disabled by a device policy, the request goes to the administrator. The version needed in both cases is v18.33141.0 or later.